Telling a rate limit error from an overloaded error programmatically is a matter of comparing symbols in the Anthropic Ruby SDK. One appears as `:rate_limit_error` and the other as `:overloaded_error`, among further possible values. A Ruby program gets the symbol by rescuing `Anthropic::Errors::APIStatusError` around its Claude API call and reading the `.type` field.

```ruby
begin
  client.messages.create(model: :"claude-opus-5-6", max_tokens: 16000, messages: messages)
rescue Anthropic::Errors::APIStatusError => e
  case e.type
  when :rate_limit_error then puts "rate limited"
  when :overloaded_error then puts "overloaded"
  else puts e.type
  end
end
```